**Q: I need the bucket name, region and owning account for our Anthropic External Storage. Where does the Terraform data source put those, and does it differ by cloud?**

They are under `provider_config` on the Anthropic Terraform provider's `anthropic_beta_external_storage` data source, which has nested `aws` and `gcp` attributes, all read-only.

`provider_config.aws` holds `account_id`, the 12-digit ID of the AWS account that owns the bucket, along with `bucket_name` (without `s3://`) and `region`, the bucket's AWS region.

`provider_config.gcp` holds `bucket_name` (without `gs://`), `project_number`, the number of the Google Cloud project that holds the bucket, and `region`, the bucket's Google Cloud region. The main difference is ownership: AWS uses an account ID, and Google Cloud uses a project number.